A long agent loop built on Claude's computer use tool keeps growing, at about 1,000–1,800 input tokens per screenshot, toward the API's image count and request size limits. The history needs trimming before it gets there, and the method depends on the model. Where thinking is not preserved, deleting older screenshots (pruning) is the approach to take. On a model with preserved thinking, such deletions invalidate the thinking that follows them, so the better choice is on-demand compaction, which is in beta.